**A teammate suggests having our Inference hooks server return `allow` for every file and just log the real decision for a while. Legit approach? Any catch?**

It's a legitimate way to trial file checks (beta) in Claude Enterprise's Inference hooks while prompts and tool calls stay enforced, which shadow mode can't do because it stops all blocking. Stay in your current **Mode**, have the AI security server answer `allow` to each file frame, and log the verdict it would have returned. Once those logs look right, start returning the real verdicts.

The catch is the circuit breaker. With this approach, failed file frames count toward it, and a trip doesn't affect files only: prompt checks stop too. Unreliable file handling can therefore interrupt the enforcement you wanted to keep.